During code review, Kwame notices that a junior colleague replaced a counted loop in their Kotlin chatbot with `while (true)`, reasoning that a fixed limit might cut off long research questions. Kwame worries about a conversation that never settles.

His concern matches the design of the Kotlin tutorial client for the Model Context Protocol (MCP). Its tool-use loop has two exits: Claude answers with no `tool_use` blocks (the blocks that request a tool call), or the constant `MAX_TOOL_TURNS` is reached. The cap should stay in place, so that a run which keeps requesting tools stops with a visible message.

```kotlin
repeat(MAX_TOOL_TURNS) {
    // collect text into finalText and tool_use blocks into toolUses
    if (toolUses.isEmpty()) return finalText.joinToString("\n")
    // run the tools, send the results, get the next response
}
// wantsTools is true if the last response still contains a tool_use block
if (wantsTools) finalText.add("[Stopped after $MAX_TOOL_TURNS tool-use turns]")
```

When a question needs more turns, the cap can be raised.